Priya builds infrastructure tooling, and her setup takes two steps: one call opens a blank workspace and a second call points it at an environment. When the second call fails, she is left with workspaces that are attached to nothing.

On a Model Context Protocol (MCP) server, that workspace is named by a state handle, the identifier a creation tool returns for later calls. SEP-2567 (created 2026-03-11, status Final) recommends that creation tools take parameters. It compares two designs:

```
create_context(cluster="staging")   // preferred

create_context()                    // two steps
set_cluster(ctx, "staging")
```

The first form costs one round-trip instead of two, and the state can never exist half-configured. Priya should move the `cluster` setting into the arguments of `create_context`, so that any handle it returns already refers to a configured context. This is non-normative guidance, and servers may shape handles to fit their domain.